**I assumed Claude Code always shows a plugin's settings dialog on install, but mine has unset options and nothing popped up. What triggers it?**

Installing is not enough by itself. Inside a Claude Code session, the dialog for a plugin's `userConfig` options (the values declared in `.claude-plugin/plugin.json`) opens on its own in two cases:

- The user installs the plugin with `/plugin` or `/plugin install`, and at least one option is marked `required`, lacks a `default` value, and hasn't been set.
- The user enables the plugin from the **Installed** tab in `/plugin` while any option, required or not, is still unset.

If your unset options are all optional or have a `default`, the install condition isn't met. Enabling the plugin from the **Installed** tab uses the broader rule and does bring up the dialog.